Suppose an Admin API key with only the `read:plugins` scope tries to read a plugin marketplace while naming an organization other than its own. The Claude API answers with a 404. The same holds for every key except one with `read:org_audit` or `read:compliance_org_data` that was created for all of a parent's linked organizations. For the rest, their own organization's ID is the single permitted value of `organization_id` on Get Plugin Marketplace, part of the Claude Enterprise-only Plugins API.